On Claude Platform on AWS, four groups of Admin API endpoints work: workspaces, external keys for CMEK (customer-managed encryption keys), telemetry destinations, and usage and cost analytics (beta). Requests to them pass through Amazon's gateway and are signed with the user's AWS credentials. Admin API keys and OAuth tokens, the two credential types the Admin API normally takes, don't work on this platform. For the analytics endpoints, the IAM actions `ListAccountUsage` and `ListAccountCost` authorize the calls.